**The latency report for our Claude API app marks a change as a "trade". What does that word mean there?**

A trade is a change that earned "kept" status in a measured latency search, so it did its job on the workload, but that costs quality or money. The label affects how the change is tested in combinations, the sets of changes switched on together. The main set holds every kept change that isn't a trade. Each trade is then added to that set one at a time. With two trades, you run the set plus the first trade and, separately, the set plus the second, on each configuration carried forward.